**Q: If I validate my GitHub plugin marketplace through the Plugins API, is the result just pass or fail, or do I learn what's broken?**

You get more than a verdict. The Validate Plugin Marketplace Repository endpoint (`POST /v1/organizations/plugin_marketplaces/validate_repository`) answers three questions in its report. First, it says whether the marketplace's `marketplace.json` file is well-formed. Second, it lists the plugins that a synchronization into claude.ai would skip, with the reason for each. Third, it names the plugins that have warnings.

That lets you fix a malformed `marketplace.json` or a skipped plugin before you connect the marketplace. The endpoint works on public GitHub repositories and belongs to the Plugins API, which is limited to Claude Enterprise organizations that do not have HIPAA readiness enabled.